To finish with one written change to make during the week, a learner works from the task list begun in Lesson 1. Each task gets a fast, instinctive note covering its place on every AI property's continuum and the mitigations it may call for. A single task and a single change are then selected and recorded. Claude Academy calls this exercise "Your Commitment," and it closes the AI Capabilities and Limitations course.